# Worked example: auditing setup and code cells with cookbook-audit

The cookbook-audit skill in Anthropic's claude-cookbooks repository has Claude watch for common anti-patterns in four areas of a notebook: introduction, setup, code presentation and conclusion. For detailed good and bad examples, it sends Claude to `style_guide.md`. This example follows two of those areas through an imagined draft.

**The draft's setup.** It opens with three cells, each running its own pip install command and printing a full log. The next cell sets a key:

```python
os.environ["API_KEY"] = "your_key"
```

Every later API call then spells out the model name again.

**Setup findings.** All four setup anti-patterns are present. The install output is noisy because it lacks `%%capture`, which suppresses a cell's output. The pip install commands are separate rather than grouped. The key is assigned through `os.environ` instead of dotenv. The model name is hardcoded throughout instead of living in a `MODEL` constant. The fix is one grouped install under `%%capture`, a `MODEL` constant at the top, and this call in place of the assignment:

```python
dotenv.load_dotenv()
```

**The draft's main content.** Several code blocks arrive with no text ahead of them and nothing afterward. One comment narrates each step the code takes, and a long paragraph explains an obvious line.

**Code presentation findings.** Here too all four faults appear: missing explanatory text before code, no account of what was learned after running it, comments describing "what" the code does when code should be self-documenting, and over-explanation of obvious code. The recommendation is context before code, insights after code, and comments that explain "why."